**The remote session list gave me an ID, and seconds later the messages call for that same ID said "not found". How can both be right?**

Check the session's `status` in the list entry. In the Compliance API for Claude Enterprise, `GET /v1/compliance/apps/sessions/remote/{session_id}/messages` answers `404 Not Found` for a session that is still `pending`, even though the session exists.

The endpoint returns the same 404 in three other cases:

- The session has been deleted.
- No session with that ID exists.
- The session belongs to an organization that your Compliance Access Key cannot read.

A 404 therefore has four possible causes, and the status code alone doesn't single one out. Confirm the ID, the session's status, and which organizations your key can read before you decide what happened.